**Q: I asked Claude to install a plugin for me with `claude plugin install ... -y`, and the flag seemed to do nothing. Isn't `-y` supposed to skip the confirmation?**

It does, but only outside a session. On `claude plugin install`, `-y` (long form `--yes`) accepts the displayed install command without the `Run this command now?` prompt. That prompt appears for plugins whose marketplace entry runs a command to install them or sets a `headersHelper` for the download.

Claude Code ignores `-y` when the command runs inside a Claude Code session, which includes Claude's Bash tool and hooks. The fix is to run the install yourself, from your own terminal:

```bash
claude plugin install formatter@my-marketplace -y
```